An application that forces Claude to call a tool gets an error if the same Messages API request also sets a fixed thinking budget. One that expects Claude to think between tool calls needs a beta for that while the budget is in place. The shared cause is the `thinking` setting with type `"enabled"` and `budget_tokens`, known as extended thinking. It is deprecated, serves earlier models only, and is rejected by Claude 4.7 and later.